**Shell error messages as `tool_result` content**

Shell error messages are the texts bash prints when it can't carry out a command, and the Claude API bash tool expects the application to pass them on. Two examples are "bash: nonexistentcommand: command not found", for a command that doesn't exist, and "bash: /root/sensitive-file: Permission denied", for a permission issue. Each one is returned as the `content` of a `tool_result` whose `is_error` is `true`:

```json
{
  "type": "tool_result",
  "tool_use_id": "toolu_01A09q90qw90lq917835lq9",
  "content": "bash: /root/sensitive-file: Permission denied",
  "is_error": true
}
```